**Q: My guess is that the chart is the centerpiece of a Claude for Legal dashboard. Is that how the template treats it?**

No. The dashboard template in Anthropic's claude-for-legal repository gives that role to the summary stats line, the color-coded counts that sit directly under the title. It says of that line: "This is the most valuable line. Make it scannable." The template's sample reads:

"40 findings: 🔴 3 blocking · 🟠 8 high · 🟡 15 medium · 🟢 14 low — 6 due this week."

The line gives a total, breaks it down by severity from red for blocking to green for low, and ends with how many items are due this week. Charts come further down, after the reviewer note, and are capped at two.